`new Default()`, assigned to `Fallbacks` on a beta messages call in the Anthropic C# SDK, makes the result of a refusal depend on its category. If the category has a recommended fallback, that recommended model re-serves the request within the same API call. If it has none, the refusal stands. This is the `"default"` form of server-side refusal fallbacks, a beta documented only for the Claude API and Claude Models on Google Cloud (Anthropic managed).

```csharp
Fallbacks = new Default(),
Betas = ["server-side-fallback-2026-07-01"],
```